The "Claude Opus 4.7 or earlier" steps for Claude Fable 5.2 contain two changes for Messages API code. One is to remove any context-window beta header from requests. The other applies only if your code rebuilds the conversation history in order to update instructions: send a mid-conversation system message in place of the rebuild. Because the extra step groups are cumulative, projects on Claude Opus 4.6, Claude Opus 4.5 and Claude Opus 4.1 make both changes too, in addition to the steps for their own groups.